# Design note: isolation and credentials in Claude Code cloud sessions

**Scope.** This note covers the environment in which Claude works during a Claude Code cloud session, which is a session that runs on cloud infrastructure with code from a GitHub repository.

**One virtual machine per task.** Starting a cloud session causes Claude Code to create an isolated virtual machine. The user's GitHub repository is cloned into it, and the machine arrives pre-configured with common development tools and language ecosystems. The isolation is complete: the virtual machine exists solely for that one task.

**Security controls.** The virtual machine includes controls such as restricted network access and protected credential handling.

**Network access.** Restricted does not mean fixed. Some tasks have to reach the network, for instance to install packages or to fetch data. For those cases the user can configure what level of internet access the environment has. A user planning a task should consider whether it downloads anything and set the level accordingly.

**GitHub authentication.** The session has to work with the user's repository, yet the user's credentials are not placed where Claude is running. A secure proxy manages GitHub authentication, so those credentials never exist directly in the working environment.

**Summary of what is and is not in the virtual machine**

| Item | Present in the environment? |
|---|---|
| Clone of the GitHub repository | Yes |
| Common development tools and language ecosystems | Yes, pre-configured |
| Internet access | Restricted, at a level the user can configure |
| The user's GitHub credentials | No, authentication goes through a secure proxy |